Stopping a department head from running smart reports in a Claude Enterprise organization involves no waiting period: their delegated access is withdrawn immediately, and the screen confirms that they can't run reports anymore. The person making the change must be an Owner, a Primary Owner, or in a custom role that has the **Analytics** permission along with **Identity & Access**. They open **Manage access** from the smart reports page, find the department head's row, and click "✕", the **Remove** button.